**Q: Can I point Claude Code at the Console organization that gets my Team plan's API credits, so coding sessions come out of that pool?**

Those credits won't pay for it. The monthly API credits from Claude Max, Ultra, and Team plans cover the Claude API, Claude Managed Agents, the Claude Agent SDK, and the playground in the Claude Console. Claude Code is excluded.

When an organization holds only these plan credits and sends a request they don't cover, such as a Claude Code session, Claude Code shows:

```text
Credit balance too low · Add funds: https://platform.claude.com/spending/billing
```

You can see this message while the **Promotional credits** section of the Billing page still lists an unspent amount, since that amount applies only to the covered products.